**Q: Our proxy writes the client's port after the IP in X-Forwarded-For. Any problem for the Claude apps gateway with IPv6 clients?**

There is a problem if the proxy adds the port to an IPv6 address without wrapping the address in brackets. The Claude apps gateway may interpret such an `X-Forwarded-For` entry as a different address, or it may not read the entry at all. The fix is on the proxy side: turn off its port option. This matters when the proxy is listed in `listen.trusted_proxies` in `gateway.yaml`, since the gateway then trusts that header from the proxy and records the client IP for per-IP rate limiting and audit.